**Plenty of instructors see AI study tools as a way to cheat. How does Pensive position itself differently, and has any school actually gone along with it?**

Pensive aims to build what it calls an AI Teaching Assistant, or AI TA, that supports a course's team of human TAs and gives students personalized learning. Co-founder Yoonseok Yang had seen instructors regard many student AI tools as cheating tools, so he wanted one that advances critical thinking. In his words: "We wanted to become an AI TA endorsed by institutions and loved by educators rather than being viewed as a cheating tool." Anthropic's case study on the company, which builds on Claude, says this approach led to partnerships with instructors at institutions including Columbia University, Harvey Mudd and UC Berkeley, Yang's alma mater.